While a Claude Code session was building a feature in its own copy of the repository, Hana asked it to also tweak a config file back in her original project folder. The edit was refused, and she wanted to know whether something was broken.

Nothing was broken. Her session was isolated in a git worktree, a separate working directory with its own branch, which happens when you start with `--worktree` but not `--tmux` or when Claude uses `EnterWorktree`. In that state Claude Code blocks any `Edit`, `Write` or `NotebookEdit` call whose target path lies in the main checkout, the original folder the worktree came from.

Hana has two ways to change that config file. She can open it and edit it herself, or she can start an interactive Claude Code session in the main checkout and make the request there.